Picture a developer on Claude Platform whose application has no approved user profile yet. The Claude Console asks about end users while Enterprise Frontier Safeguards (EFS) is selected, and the developer chooses **No**. That answer either creates a user profile or selects one, and the profile is marked as non-promptable. It is the whole-application user profile, and it still needs Anthropic's approval, so the developer waits for that. Its ID can be copied from the Console's **User profiles** page.